Logs from a music studio's mixing assistant show entries named `left_click` and `screenshot`, yet the mouse pointer never moves. The developer had assumed that the clicks happened automatically.

With the computer use toolset on Claude Platform (`computer_toolset_20260801`), these entries are requests for the application to carry out. Each call is a `tool_use` block whose `name` is the member tool, meaning the specific action, and which carries `"toolset_name": "computer"`:

```json
{
  "type": "tool_use",
  "id": "toolu_01WkoTUvSHDzTBu2xnGk8Ep8",
  "name": "left_click",
  "toolset_name": "computer",
  "input": { "coordinate": [512, 742] }
}
```

Several of these blocks often come in one turn, which is called a batch action. The studio's application runs every call, in order, in an environment that the developer controls. It then returns one `tool_result` block for each `tool_use` block and calls the API again.